**Q: I'm new to tool use on the Claude API. Claude Sonnet 5.5 thought for a bit and asked for my weather tool, and I ran it. What goes in `messages` for the next request?**

Send three turns in order: your original user message unchanged, Claude's whole first response as an assistant turn, and a user turn holding the tool result. In the Python SDK, pass `response.content` as is, so every block (`thinking`, `redacted_thinking`, `text`, `tool_use`) keeps its order and content.

```python
tool_block = [b for b in response.content if b.type == "tool_use"][0]
messages = [
    {"role": "user", "content": question},
    {"role": "assistant", "content": response.content},
    {"role": "user", "content": [{
        "type": "tool_result",
        "tool_use_id": tool_block.id,
        "content": json.dumps(tool_result),
    }]},
]
```

Here `question` is the text you first sent and `tool_result` is your tool's output. In a Claude Cookbook test on Claude Sonnet 5.5 with adaptive thinking, this full replay succeeded with `stop_reason=end_turn`.